Launch day for a fleet-maintenance assistant's new no-retention tier is set, and the release manager asks whether client screening can trail the launch by a few weeks. Anthropic has given the company a later date for one Claude model.

On Claude Platform the tier is zero data retention (ZDR), and the clients are end customers, the company's own customers. For the models that the eligibility check covers, the check's steps must be finished before any end customer is offered ZDR. The later date changes this for that one model only: its steps are due by the date Anthropic gave, while the other covered models keep the before-offering rule. The company might also need to accept the **Platform Zero Data Retention terms** ahead of that later date.